**I was under the impression that New Relic, Dynatrace and Honeycomb can't show what my Claude API calls are doing. Still true?**

That impression is mistaken. All three are Anthropic partner platforms for Claude OpenTelemetry traces. New Relic is described as an intelligent observability platform, Dynatrace as observability built for the age of AI, and Honeycomb as an observability platform for the new shape of software. The Claude API and the Anthropic SDK can trace Messages API requests, tool uses and Managed Agents sessions and send the spans to them. You can then debug failed or slow requests, track token spend and latency, and see each Claude request inside your application's own traces, linked to the user or feature that sent it.